**Q: Our backend is split between TypeScript and Python, both on the Claude Agent SDK. I assumed keeping a conversation alive across several user messages works the same in both. Does it?**

It doesn't. The two SDKs use different calls to keep a session open in the long-running pattern, where a persistent container maps each active session to a long-lived query and its `claude` CLI subprocess.

- **TypeScript Agent SDK:** use streaming input to add turns to a session that is already active.
- **Python Agent SDK:** use `ClaudeSDKClient`, which holds a session open across turns.

Your TypeScript services should therefore feed each new user message in as streaming input, while your Python services should keep a `ClaudeSDKClient` for the conversation.